**Q: I only want to see if the Claude API is reachable from my server. I figured I could skip the key and just fire off a quick test call. Does that work?**

No, that shortcut leaves out a required piece. Requests to the Claude API need a valid API key, and the test request used for a connectivity check is made with that key like any other request. Get the key first by logging in to your Claude Console account and creating one there. Then send the test request with the key and look at whether it succeeded, for example by examining the response status code, the response body, and any error messages.